At the end of a busy sales day, Henrique, a billing assistant at a furniture retailer that uses Bling, is unsure which invoices have gone through and which are still waiting. He would like to ask one question rather than open each record.

Bling MCP, the Claude marketplace plugin that connects a Bling account to Claude, has a capability called Invoicing & Fiscal (NF-e), where NF-e refers to the invoices handled as tax documents. It lets users verify tax document status, check pending NF-e invoices and monitor fiscal compliance. Henrique can ask Claude in natural language which NF-e invoices are pending or what status a given document has.

Three of the plugin's listed tools have NF-e in their names, for generating one from a sales order, authorizing one and retrieving one:

```
generateSalesOrderNfe
authorizeNfe
getNfe
```